**Note: what an export asks for versus what Claude's memory keeps**

Anthropic's recommended prompt for pulling memory out of another AI service casts a wide net. It requests instructions about how to respond (tone, format, style, "always do X", "never do Y"), personal details such as name, location, job, family, and interests, then projects, goals, and recurring topics. It also covers tools, languages, and frameworks, preferences and corrections, and any other stored context. A user may customize the prompt to leave out sensitive information before importing.

Claude's memory has a narrower aim. It is designed to focus on work-related topics so that Claude is a more effective collaborator, which means imported personal details unrelated to work may not be retained. Imports are also experimental and may not always be incorporated successfully.

A separate record is available on the exporting side. If the previous service supports generating files, the user can ask it to export the memory as a Markdown file and save a copy.

In Claude's new memory experience, the saved result is at Settings > Your Claude, behind "Open" next to Claude's memory, or at Settings > Memory in the older layout. Specific information can be added there through the "Tell Claude what to change" box, or by asking Claude in chat. Claude Duet's working notes are left out of this view, and a user who wants them removed deletes their Claude Duet data.